# Before and after: dropping the zip step from a Python publishing script

A Claude Enterprise team creates plugins through the Plugins API (`POST /v1/organizations/plugins`) with the Python SDK and an Enterprise Admin API key. Its script zipped the plugin first, and the team wanted to remove that step.

**Before.** One archive, opened in `"rb"` mode:

```python
client = anthropic.Anthropic()

with open("dist/sales-toolkit.zip", "rb") as archive:
    plugin = client.organization.plugins.create(files=[archive])
```

**After.** One multipart part per file:

```python
client = anthropic.Anthropic()

with (
    open(".claude-plugin/plugin.json", "rb") as manifest,
    open("skills/account-research/SKILL.md", "rb") as skill_md,
):
    plugin = client.organization.plugins.create(
        files=[
            (".claude-plugin/plugin.json", manifest),
            ("skills/account-research/SKILL.md", skill_md),
        ],
    )
```

**What changed.** Each entry became a `(filename, file)` tuple. Writing `files=[manifest, skill_md]` would not work: the SDK sends a bare file object under its base name, and a manifest named only `plugin.json` is not found. The API accepts either form, a single `.zip` or `.plugin` archive or path-named parts, and the archive remains the right choice wherever paths cannot be set.

**What did not change.** Neither snippet passes `marketplace_id`, so both target the organization's library marketplace, the default destination that is created on first use. There, a skill whose name matches an organization skill produces `409` `skill_name_taken`. If an organization skill called `account-research` existed, the team would rename its skill or remove the organization skill in claude.ai.

Both snippets also finish the release in one call. The first version is stored and becomes the served version (the one members get), and the returned plugin reports it in `plugin.served_version_id`.